**`str_replace_based_edit_tool`: one tool name, four commands**

`str_replace_based_edit_tool` is the name of Claude's text editor tool in the Claude Messages API, a client-side tool that runs in the developer's environment. It has four commands: `view`, `str_replace`, `create` and `insert`. Whichever one Claude picks, the request comes as a `tool_use` content block under this same name. Its `input` object holds `command`, `path` and any parameters particular to that command, such as `file_text` for `create`:

```json
{
  "type": "tool_use",
  "id": "toolu_01A09q90qw90lq917835lq9",
  "name": "str_replace_based_edit_tool",
  "input": {
    "command": "create",
    "path": "notes.txt",
    "file_text": "First draft\n"
  }
}
```